# Symptom and cause: requests for a Claude Tag Bundle's contents

A Claude Tag Bundle has repositories, plugins, credentials and domain entries, and the Claude Tag API (beta, Claude Enterprise organizations only) reads and changes them. Match your symptom to an entry. "Code" refers to `error.details.error_code` in the response.

**Even reading the plugin list returns `403`, with no code.**
Two causes are possible. If the request left a Claude sandbox with restricted network access, send it from outside the sandbox. If your organization uses a customer-managed encryption key (CMEK), any request for a Bundle's repositories, plugins, credentials or domain entries can return `403`, and a read is no exception. Your Anthropic account team can tell you which restrictions on Bundle changes apply.

**The `403` includes a code.**
Look the code up among the access errors. The cause is the kind of key, its scopes, or a change that your organization can't make. For example, `api_key_scope_missing` appears when the key lacks `read:claude_tag` for a read or `write:claude_tag` for a change.

**An update to repositories or plugins returns `400`, with no code.**
Read the message and correct what it names. Inputs that a Bundle request rejects include:

- a repository entry that matches none of the repository entry forms
- a field that a plugins request doesn't know
- an added plugin entry that isn't a plugin ID

The same status is returned when the operation doesn't apply to this channel, workspace, Bundle or organization.

**A credential ID that worked before returns `404`.**
Don't conclude that the credential was deleted. Replacing its secret in claude.ai assigns another ID. List the Bundle's credentials, and look for one with the same name and hosts. Do the same check when a resent `DELETE` for the credential returns `404`.